**Keep it or drop it when the signals are ambiguous**

Two unclear outcomes come up while tuning a Claude-powered app against a fixed eval. In one, the test split improves even though the train split, which the analyzer studied, got worse. With few repetitions per case, that result is not trusted until it shows up again, so the edit survives only if another run repeats it. In the other outcome, two rounds tie, and the more recent one wins. Both decisions are part of the loop in the `/claude-api hillclimb` workflow.